**First time doing this OAuth flow. My handler makes the pushed authorization request and then always redirects, whatever came back. A reviewer flagged it. Why?**

The redirect has to be conditional. In the approval flow for Linked billing, a beta feature of Claude Platform, you make the pushed authorization request before sending the customer's browser off to approve your OAuth app. That approval is what creates the connection between their Claude organization and one of your user profiles.

When the pushed authorization request fails, don't redirect the browser. Change the handler so that it checks the result first and takes the redirect path only after a request that succeeded.